# Data inventory: what a self-hosted sandbox moves and what it leaves with Anthropic

This inventory applies to self-hosted sandboxes in Claude Managed Agents. The feature is in beta under the header `managed-agents-2026-04-01` and is offered, also in beta, on the Claude API, Claude Platform on AWS, and Claude Models on Google Cloud (Anthropic managed). The "worker" below is the environment worker, the process you run to claim sessions from a `self_hosted` environment's queue.

| Item | Location |
|---|---|
| Tool execution | Your infrastructure; the worker runs each requested call locally |
| Files and network egress | Your infrastructure |
| The model and the agent | Anthropic's side |
| Tool inputs and outputs | Flow to Managed Agents on Anthropic's side |
| Skills and memory stores | Stored by Anthropic; your sandbox holds a copy for the session |
| Session transcripts | Persist until you delete them |

Two rows are easy to misread. The first concerns tool results. A command may run on your server, but the worker posts its result back, because the model needs that result to determine the next step. Whatever a tool call returns therefore leaves your infrastructure.

The second concerns retention. Owning the sandbox has no effect on zero data retention (ZDR) status. Managed Agents is not ZDR-eligible, apart from self-hosted Managed Agents under Legacy ZDR, and sessions are stateful resources.

The similar names deserve care. A *self-hosted sandbox* replaces only the Anthropic-managed cloud sandbox, and it suits cases where execution, files and egress should stay on machines you control. *Self-hosted Claude Managed Agents* is the option for running the whole service on your own infrastructure.